Two repairs are waiting at a warehouse robotics firm, and the team is arguing about which goes first. A credential for Claude's path to the robot telemetry tools leaked, and the review afterward showed that the firm's own certificate had been withdrawn too.

For a Claude Enterprise MCP tunnel the order is fixed. When a connect token leaked and the tunnel's certificate authority (CA) was revoked, deploy the new connect tokens first: the Owner creates one for each cluster or host that used the leaked token, and the engineer deploys them. Replace the revoked CA after that.

Expect failures in between. Once a CA is revoked, requests fail immediately on any install that still uses it, until an Owner adds it again or you replace it. Never add a CA again if its key could be exposed.